**I assumed `claude --permission-mode ... remote-control` applies that mode to every remote session. Why does Claude Code refuse to start?**

That assumption is wrong: a global `claude` flag placed before the `remote-control` verb never reaches the sessions Remote Control starts. For flags that would restrict or configure those sessions, Claude Code refuses to start instead of dropping the flag. Examples include `--settings`, `--setting-sources`, `--permission-mode`, `--disallowed-tools`, and `--mcp-config`.

The error names the offending flag. With `--settings`, it begins like this:

```text
Error: `--settings` before `remote-control` is not carried over to the sessions Remote Control starts, so Remote Control refuses to start rather than drop it
```

Take the flag out of the position before the verb, and give Remote Control's own options after it.